# Code review: a draft `marketplace.json` for Claude Code

The file under review defines a Claude Code plugin marketplace.

```json
{
  "name": "skills-dir",
  "owner": { "name": "Data Tooling" },
  "descripton": "Shared skills for analysts",
  "plugins": []
}
```

**`name`: change required.** Claude Code already uses `skills-dir` for plugins that it auto-loads from `.claude/skills/`, so no marketplace may be called that. You may have seen `{"source": "skills-dir"}` in `strictKnownMarketplaces` or `blockedMarketplaces`. That is a source value accepted only in those policy lists, and it doesn't make the string usable as a marketplace name.

When you choose a replacement, avoid the related names too: `inline` (plugins loaded through `--plugin-dir`), `builtin` (built-in plugins), `synced` (plugins synced from a claude.ai account), and `claude-plugin-test`.

**The author's alternative, `constructor`: also unavailable.** From Claude Code v2.1.296, `claude plugin marketplace add` turns away names that match a member found on every JavaScript object. The set is `constructor`, `hasOwnProperty`, `isPrototypeOf`, `propertyIsEnumerable`, `toLocaleString`, `toString`, and `valueOf`, and the message is `Claude Code reserves this name and cannot register a marketplace under it`.

**`descripton`: typo.** The intended key is `description`. Loading the file won't expose this mistake, because Claude Code ignores keys it doesn't know, whether they are top-level or inside a plugin entry. Run `claude plugin validate <path>`, which prints a warning for each unknown key.

Suggested revision:

```json
{
  "name": "analyst-skills",
  "owner": { "name": "Data Tooling" },
  "description": "Shared skills for analysts",
  "plugins": []
}
```